Facing hundreds of claims-processing files that include patient data, a backend developer has been opening one Claude Code session after another. She wants a script that spreads the work across many helpers.

Dynamic workflows do this: they run many subagents from a script. Her Claude Enterprise organization has the HIPAA configuration applied, which brings Claude Code and Cowork sessions on a member's own computer (local mode) under its Business Associate Agreement (BAA) with Anthropic. In those local sessions, dynamic workflows are covered under the BAA, so they can process protected health information (PHI).

They are off by default, however. An Owner has to turn them on in Organization settings > Claude Code before she can use them, and whether to allow them is her organization's decision.